Two pieces of information go to the user once a new eval for their Claude app is finished: the location of every artifact and the score that the baseline run produced. By then the user has reviewed the input set, validated the grading method and received a runnable script. Stating those locations and that score is how the handover in `/claude-api build-eval` ends. Per-case detail is left to `report.html` instead of being listed in the chat.